To look up a company in NAPR, the public registry, or to see the official NBG exchange rates, a user can ask Claude in plain language once the right plugin is connected. Both lookups belong to the same tool that links Claude to the financial systems of companies in Georgia: the Waybill.ge plugin from the Claude marketplace.